Parallel Search, a Claude marketplace plugin, splits its features by whether a Parallel account is needed. Search, Fetch, Decisions and fast image search work without one, subject to usage limits. Research, advanced image search and monitoring require sign-in. The listing adds that tool availability varies by account and client.